**Standing instructions and late instructions in the Claude API (TypeScript SDK)**

System text can sit in two places in a Claude API request, and the moment at which an instruction becomes known decides between them.

An instruction that applies from the first turn goes in the top-level `system` field of `client.messages.create`, beside `model`, `max_tokens` and `messages`. A plain string is enough:

```typescript
const response = await client.messages.create({
  model: "claude-opus-5-6",
  max_tokens: 16000,
  system:
    "You are a helpful coding assistant. Always provide examples in Python.",
  messages: [{ role: "user", content: "How do I read a JSON file?" }],
});
```

Other instructions come from the operator, meaning the application that runs the conversation, only after several turns have passed. Mode switches and injected state are typical cases. Rewriting `system` at that point would change the cached prefix, the unchanged opening part of the request that prompt caching reuses. On models that support mid-conversation system messages, the application appends a `role: "system"` entry to `messages` instead. The prefix survives, and the entry still has operator authority.

```typescript
const response = await client.messages.create({
  model: MODEL_ID, // must support mid-conversation system messages
  max_tokens: 16000,
  system: [
    { type: "text", text: STABLE_SYSTEM, cache_control: { type: "ephemeral" } },
  ],
  messages: [
    ...history,
    { role: "user", content: userMessage },
    { role: "system", content: "Terse mode enabled - keep responses under 40 words." },
  ],
});
```

Here `system` is an array holding one text block marked for caching, and the late instruction closes the array of messages. The call is the ordinary one, with no beta header.

Position is restricted on both sides. Before the entry there must be a user message, or an `assistant` message that ends in server-tool use, which rules out `messages[0]`. After it there may be an `assistant` turn or nothing, so a user message cannot come directly next.